**`budget_tokens`, sampling parameters and prefill on Claude Haiku 5.5**

`budget_tokens` (manual extended thinking), `temperature`, `top_p`, `top_k`, and assistant message prefill can each produce a 400 error on Claude Haiku 5.5, which launched on October 7, 2026. Code written for Claude Haiku 4.5 that uses any of them can therefore break. Returned thinking blocks are another risk: a request that sends them back after `system`, `tools`, or earlier turns have changed can also fail with a 400 error on Claude Haiku 5.5.